Who gets to pull the plug on encryption? A museum group using a Claude-based audio-guide script writer puts that to the developer after learning that the key protecting its safety data belongs to the software company rather than to the museums.

Under Enterprise Frontier Safeguards (EFS) on Claude Platform, the answer follows possession: whoever holds the key can revoke it for the traffic that uses that key. While the vendor holds the key, revocation is the vendor's decision. If the museum group needs that power, it should hold its own key alongside its own bucket in Amazon S3 or Google Cloud Storage, attached to a workspace that the vendor links to the group alone. The group can then revoke the key, and the revocation applies to the traffic using it, which is the group's own.